**Q: I'm new to this and writing a parser for Claude Enterprise's per-user cost report. What does the outer layer of the JSON response contain?**

The legacy Get Per-User Cost endpoint (`GET /v1/organizations/analytics/user_cost_report`) returns an object with five top-level fields:

- `data` is the array of cost rows for the current page.
- `data_refreshed_at` is the timestamp of the export that served the response, or null.
- `has_more` is a boolean that tells you whether another page exists.
- `next_page` is the cursor for that page, or null.
- `organization_id` is the ID of the organization.

If this is a brand-new integration, use `GET /v1/organizations/analytics/cost` in the Usage and Cost Analytics API instead, since the per-user report is a legacy endpoint.